**If I hit the tunnel reveal endpoint twice, do I get two different tokens?**

You get the same one. The Claude Admin API's Reveal Tunnel Token endpoint (`POST /v1/organizations/tunnels/{tunnel_id}/reveal_token`) returns the MCP tunnel's current connection token, and repeated calls give back an identical value until that token is rotated. Only after a rotation will a call show a different value.

For example, if two deployment scripts each reveal the token for the same tunnel and no rotation happens between them, both receive matching strings. The endpoint is deprecated and due for removal after a migration window, with `/v1/tunnels` on the Claude API as its successor for new integrations.